**Troubleshooting: blocking your site from Claude web search**

**"I added `noindex`, but people can still open the page."**
That is how the `noindex` robots meta tag works. The tag instructs Anthropic's search partners not to index the content, so they don't send it to Anthropic in response to a web search query, and it stays out of Claude outputs that use web search. It does not shut visitors out. The page can still be linked to and visited through other web pages, and users who have the link can open it directly. The tag applies to all content types.

**"I want my images and videos kept out of Claude's web search."**
Add `robots.txt` rules that block those media files. The search partners index an image or video only when their bots are allowed to crawl it, so disallowing crawling prevents them from accessing the file. Anthropic lists this method as applicable to images and video.

**"I need a bot-level block that isn't limited to media."**
Disallow Anthropic's bots. This option for blocking or removing a website from Claude web search is applicable to every content type, and Anthropic has its own instructions for setting it up.

**"My URL is already showing up in Claude outputs."**
Email Anthropic a request to block access to the URL, which is possible for any content type. Include information that proves you own it. Accepted proof can be an SSL certificate, a receipt for the domain registration payment, a WHOIS lookup result, an ICANN registration, or use of a domain-specific email address.